Three colleagues at a recipe publisher disagree about who should score the answers that their prompt produces. Hana wants editors to do it, Luis wants a script, and Amara wants another model to judge. They also have a prompt that sorts recipes into categories.

Anthropic's prompt evaluations course, in the anthropics/courses GitHub repository, covers all three kinds of eval, meaning an evaluation that measures prompt quality. Hana's approach is human-graded evals, written with Anthropic's Workbench in lesson 2. Luis's is code-graded evals, the subject of lesson 3, "Writing simple code-graded evals". Amara's is model-graded evals, taught with promptfoo in lesson 8, "Model-graded evals with promptfoo", and lesson 9, "Custom model-graded evals with promptfoo".

For the sorting prompt, classification evals appear twice: in lesson 4, "Writing a classification eval", and again in lesson 6, "Writing classification evals with promptfoo".